**Q: My Server Card says one version and my running server says another. I assumed the published card is the official record, so does MCP Inspector go with the card?**

No, the live connection wins. A Server Card, the static JSON description of a remote MCP server, is advisory, and the live value is authoritative wherever the two disagree.

The MCP Inspector web client (2.21.0 and later) makes such mismatches easy to spot. For a Streamable HTTP or SSE connection, the Server Card section of **Connection Info** first presents a table listing every difference between the card and the live connection, so your version mismatch shows up there. Under the table come the card's own details: its source, name, title, version, description, remotes and extensions info.